A small studio is building a browser quiz game on top of a video call, and its developer, Tomasz, wants to know when the state of the path that carries the game's messages changes. In the Zoom Video SDK for Web, the event he needs is `command-channel-status`. It fires whenever the status of the command channel changes, and the handler's payload is a `ConnectionState` value.

```typescript
client.on('command-channel-status', (payload: ConnectionState) => {});
```

The payload is the state value itself, not an object with a named field, so Tomasz reads `payload` directly. The status event is separate from `command-channel-message`, which fires when a message arrives on the channel. Both are documented in the events reference of the Zoom plugin, a partner-built Claude plugin in Anthropic's knowledge-work-plugins GitHub repository.